Batch processing on the Claude API runs requests asynchronously and takes 50% off every token in the request. The discount includes cache reads and cache writes, the tokens billed when prompt caching retrieves or stores a prompt prefix. The batch discount and the prompt caching discount therefore stack. Cache hits inside a concurrent batch are best-effort, and batching is not available for Managed Agents sessions.